**Rejected calls or an exported log after upgrading to Managed Agents 0.20.0**

Rejected MCP and model calls, a server log that gets exported, and a failed startup can all follow an upgrade of self-hosted Claude Managed Agents to 0.20.0 when header and telemetry configuration goes unreviewed. Whether the review applies depends on your setup. Do it if your deployment exports traces, sets `OTEL_LOGS_EXPORTER`, or uses `inference.headers`.